**Q: I have a big job that would suit lots of subagents, but I want a single answer at the end. Does Claude Code have anything for that?**

That describes a dynamic workflow, which Claude Code runs with its built-in `Workflow` tool. A dynamic workflow is a script that orchestrates many subagents. The orchestration happens in the background, and when it finishes you get one consolidated result. Compare this with the `Agent` tool, which spawns a subagent with its own context window to handle a task. `Workflow` is the tool to know when the job calls for a script coordinating many subagents and combining their work into a single result.